An email marketing tool uses Claude Fable 5.1 to draft campaigns, build segments and schedule sends. Its developer wants fewer permission requests, with one exception: the agent must always check before mailing the full subscriber list.

Anthropic's autonomy block, a system prompt addition against stopping early, sets the default. Claude Fable 5.1 is told to go ahead with reversible actions that follow from the request, and to halt only for destructive actions or real scope changes. A product that needs particular confirmations lists them in a sentence placed after the opening statement that the user isn't watching. Below, the sentence about the subscriber list is the developer's own:

```text
You are operating autonomously. The user is not watching in real time and cannot answer questions mid-task, so asking 'Want me to…?' or 'Shall I…?' will block the work. Stop for confirmation before sending to the full subscriber list. For reversible actions that follow from the original request, proceed without asking. Stop only for destructive actions or genuine scope changes the user must decide.
```